**A blog post showed pulling Claude spend from `/v1/organizations/cost_report`. Will that work for us on Claude Enterprise (claude.ai)?**

No. That path belongs to the legacy Usage and Cost API, which is not available to Claude Enterprise organizations. The same applies to its usage endpoint, `/v1/organizations/usage_report/messages`.

An Enterprise organization authenticates with an Analytics API key, and that key works with two APIs that report usage and cost. One is the Usage and Cost Analytics API, currently in beta. The other is the set of cost and usage endpoints in the Claude Enterprise Analytics API, which are legacy. The post describes an API for Claude Console organizations, where Admin API credentials are accepted for `cost_report`.